A tools engineer wants to place a plan inside a host that wraps whatever it receives in its own document shell, so a complete page with its own outer tags would not suit. The packer of the html-plan plugin (anthropics/claude-plugins-community), `pack.mjs`, has the `--artifact` flag for this case:

```
node runtime/pack.mjs plan.html --artifact
```

Normally the packer writes `plan.packed.html`, a single file with the runtime and local images inlined. With `--artifact` it also writes `plan.artifact.html`, which is the page without its own `<html>` and `<body>`, meant for a host that adds them. The flag adds an output and does not replace the usual one, so the engineer ends up with both files and gives `plan.artifact.html` to the host.